**Claude Haiku 5.5: cache read versus rewrite above 100,000 tokens**

Claude Haiku 5.5 read a cached conversation of about 101,000 tokens for $0.005 USD in Anthropic's October 2026 Messages API test. A top-level effort change cost $0.052 USD, and a system prompt edit cost $0.063 USD, each for the prompt side of one request. Because the requests were over 100,000 prompt tokens, the model's long context prices applied. The system prompt edit can get a 400 error on the Claude API when an earlier thinking block is sent back.